**How far a model change reaches in a Slack DM**

The reach of a model change depends on the kind of direct message. Asked in a one-to-one DM with Claude, the change is limited to the conversation where it was asked. Asked in a group DM, it covers the thread containing the request. Both cases use the same plain-language switch request that Claude Tag, on Team and Enterprise plans, accepts in any Slack thread.